The output template of growth-pulse, a skill in Anthropic's Small Business plugin, explains how Claude should handle missing data. Unavailable data sources are named once, at the bottom of the report, each with what would fix it. The template's example pairs an expired authorization with reconnecting, and an unconnected tool with a CSV export:

```
Sources unavailable this run: HubSpot (auth expired — reconnect and funnel
conversion returns), Google Ads (not connected here — export the campaign CSV).
```